**Requiring approval for each sandbox command in Chat on 3P**

Some admins of Claude Desktop on third-party (3P) want users to approve every command Claude runs while analyzing files in Chat. The default gives no such prompt, even though commands in the advanced file analysis sandbox can upload readable data to allowed hosts. A per-command prompt can be switched on, with the side effect that tasks and Code sessions follow the same rule. The admin does it by setting `"Bash"` to `"ask"` in `builtinToolPolicy`.